**How the Claude Analytics API identifies a user**

A member of an organization is identified in the Claude API's Analytics data by two strings: a tagged identifier that looks like `user_...`, stored in `id`, and an email address, stored in `email_address`. A third field, `type`, names the object type and never takes any value other than `"user"`. The object made of these three fields is `AnalyticsUser`:

```
type: "user"
id: string
email_address: string
```